**Q: If I tell the ip-legal interview "we send letters when it's a real problem," that's enough for my enforcement posture, right?**

It isn't. That exact sentence is the example of a generic answer in the cold-start-interview skill, the setup interview for the ip-legal plugin in Anthropic's claude-for-legal repository. The skill tells Claude not to write a generic posture, meaning a vague account of when and how you enforce your IP rights.

When an answer is generic, Claude is told to push gently for the concrete trigger. The skill's sample prompt is: "Give me the trigger. When you see an Instagram account using a near-identical mark on unrelated goods, what do you do?" Expect to be asked what you do in a specific situation like that one.